A team in the middle of a task with Claude in a Slack channel can have its session ended and replaced by a new one when a pipeline changes the plugins for that channel's Bundle. Any plugin the pipeline added also brings hooks and MCP servers that run in sessions using the Bundle. Both outcomes come from updating a Claude Tag Bundle's plugins through the Claude Tag API (beta, Claude Enterprise only).